**Technical interview: three prompts on the Anthropic C# SDK, with strong answers**

In every prompt, `client` is an `AnthropicClient` for the Claude API and `parameters` is a `MessageCreateParams` object describing the request.

**Prompt 1: "A single call needs another base URL and a 42-second timeout. The rest of the app must not notice."**

A strong candidate reaches for `WithOptions`, which exists on any client or service and applies a modified configuration temporarily. They point out that it reuses the same connection and thread pools and has no effect on the original object. The new options come from a C# `with` expression, and `Timeout` takes a `TimeSpan`:

```csharp
var message = await client
    .WithOptions(options =>
        options with
        {
            BaseUrl = "https://example.com",
            Timeout = TimeSpan.FromSeconds(42),
        }
    )
    .Messages.Create(parameters);
```

**Prompt 2: "Print only the text of that reply."**

The candidate should know that `message.Content` is a set of content blocks, so each block is tested in turn:

```csharp
foreach (var block in message.Content)
{
    if (block.TryPickText(out var textBlock))
    {
        Console.WriteLine(textBlock.Text);
    }
}
```

**Prompt 3: "Users dislike waiting for the whole answer. What changes?"**

The method changes and the parameter type stays. `client.Messages.CreateStreaming` accepts a `MessageCreateParams` and returns an `IAsyncEnumerable` of chunks, each of which can be handled the moment it arrives:

```csharp
await foreach (var message in client.Messages.CreateStreaming(parameters))
{
    Console.WriteLine(message);
}
```

Interviewers can ask where the `await` went. In the non-streaming version it sits in front of the call and yields one complete message. In the streaming version it belongs to `await foreach`, and the loop variable is one chunk per pass.